# Decision guide: saved setting or one-session flag in Claude Code?

Two remote features of the Claude Code CLI can be controlled either by a saved setting or by a flag that affects a single session.

**You have no preference about where cloud sessions run.** Leave `remote.defaultEnvironmentId` unset, which is the default. For cloud sessions created from the CLI, such as with `claude --cloud`, Claude Code then selects an environment from your list.

**You want the same cloud environment each time.** Run `/remote-env` and pick one. Claude Code saves the choice in your user settings (`~/.claude/settings.json`) as a string ID, which starts with `env_` for an Anthropic-hosted environment or `ccpool_` for a self-hosted one. The saved key is nested inside a `remote` object, as in this Anthropic-hosted example:

```json
{
  "remote": {
    "defaultEnvironmentId": "env_0123abcd"
  }
}
```

**You need one cloud session on a particular self-hosted environment.** Pass `--environment` with that environment's `ccpool_` ID. The flag wins over `remote.defaultEnvironmentId` for the one cloud session it creates.

**You normally keep Remote Control disconnected but want it for this session.** Keep `remoteControlAtStartup` at `false`, which makes Claude Code wait for the `/remote-control` command, and start the session with the `--remote-control` flag. The flag turns Remote Control on for one session despite the `false`.

| Need | Saved setting | One-session flag |
| :- | :- | :- |
| Cloud environment | `remote.defaultEnvironmentId` | `--environment` with a `ccpool_` ID |
| Remote Control connection | `remoteControlAtStartup` | `--remote-control` |